**Is being signed in to the Claude Console enough to enable HIPAA readiness, or does the role matter?**

The role matters. On Claude Models on Google Cloud (Anthropic managed), you open the Claude Console with the `roles/claude.admin` role. The organization has two conditions of its own: active negotiated pricing with Anthropic, and no zero data retention (ZDR) arrangement.

Allow for a delay, since the **HIPAA compliance** card can take a day or more to appear after pricing takes effect. If the organization doesn't meet the requirements, or the card still doesn't show, contact your Anthropic account representative or the Anthropic sales team at https://claude.com/contact-sales.

Enabling HIPAA readiness is permanent, and an administrator can't disable it afterward.